Listing Compliance Access Keys through Anthropic's Compliance API yields descriptions of the keys, and the secret values are never part of them. For each key you get its `id` and `name`, its `scopes`, the `is_active` flag, the `created_at` and `expires_at` timestamps, and `created_by_id`, which is either the creating user's ID or `null`. The `type` field reads `compliance_api_key`. These records make up the `api_keys` array that `GET /v1/compliance/organizations/{org_uuid}/settings`, the effective organization settings endpoint, returns.